**"A warm-sounding acoustic for small hands"**

Shoppers at a secondhand instrument store type sentences like that one into a Claude-powered search field. The developer worries that letting people write freely puts the feature in the open-ended category.

Claude Platform sorts offerings into promptable and non-promptable by what end customers can do, and free wording alone does not make an offering promptable. A typical retail shopping assistant lets customers describe what they want in their own words and returns matching listings from the developer's catalog. A typical travel search takes a trip described in the customer's own words and returns hotels or flights from the developer's inventory. Both are non-promptable, for the reason of limited output.

The instrument store fits that pattern while the search returns catalog listings. Showing Claude's unrestricted replies next to those listings would make it promptable.